**Where does Claude Tag keep the instructions we give it for a channel? I figured only an admin could see or change them.**

Claude Tag keeps a channel's instructions in channel memory, and access is wider than you expected. Anyone in the channel can read channel memory, and anyone in the channel can correct it. In an IT help channel, for example, the owner might add who handles a recurring kind of request, and any other member of the channel can read that instruction and fix it if it is wrong. If you want to know what Claude has been told about how your channel works, channel memory is the place to look.